**Continue with Claude** is the option that a dialog box in Claude presents to people as they add your connector. It comes from sign-up from your connector, a feature of signing in with Claude (beta). The dialog box starts out off for your listing and stays off until you ask Anthropic to turn it on. For testing and review, the relevant OAuth app is the one your live server uses, not your test app.